The Claude for Nonprofits plugin is installed for every verified nonprofit. Using it follows an order: the organization first gives Claude its context, and afterwards staff work with ready-made skills. Those skills cover four areas, namely marketing, hiring, fundraising, and donor relations. The installation comes with verified nonprofit status, so that is the condition for receiving it already in place.